An engineer at a freight company has two Claude API workloads, a shipment-email parser and a dispatcher chat. To speed them up, he writes nested loops that try every speed setting with every other setting. He stops when he sees how many test runs the grid would need.

That grid is a full cross of latency levers, meaning the changes that can shorten the wait. Crossing every lever with every other is unaffordable on any real eval (the task set that scores the workload). A measured latency search replaces the grid with stages, taken in order for each workload.

He would take the email parser through them on its own: agree a plan, run the current setup, measure caching, sweep model, effort and thinking, test other changes, choose two results, remove each kept change once, and re-run. The dispatcher chat gets its own staged search.